**Q: Recommended way to log from a Python MCP server?**

Use the standard library `logging` module, which writes to stderr. Create one logger per module with `logging.getLogger(__name__)`, then call that logger from your tools, the functions that the Model Context Protocol (MCP) server lets the LLM call:

```python
import logging

logger = logging.getLogger(__name__)

logger.info("Processing request")  # writes to stderr
```

That last line takes the place of `print("Processing request")`. The destination is what matters for STDIO-based servers: `print()` goes to stdout by default, and writing to stdout corrupts the JSON-RPC messages and breaks the server. Logging to stderr avoids the problem. For HTTP-based MCP servers, standard output logging is also fine.